# Including or excluding subagent events with no agent type

Some subagent completions in Claude Code carry no agent type, such as internal agents for prompt suggestions finishing in a session that has no agent name. To skip these, name the agent types you want, for example `Explore`. To catch them, leave the matcher out, set it to `"*"` or `""`, or use a regular expression that an empty string satisfies. These are the rules for `SubagentStop` matchers when `agent_type` is empty.